**Q: Our gateway stopped receiving the custom headers that we configured in Claude Desktop. The config has `inferenceGatewayHeaders`, nothing was edited, and there's no deprecation message. Any ideas?**

That key name was retired. Claude Desktop v2.37337.1 (2026-10-13) made `inferenceGatewayHeaders` an unrecognized managed configuration key, which meant that the setting no longer applied and the deprecation notice no longer appeared. Its replacement is `inferenceCustomHeaders`, and until that key was set, no custom inference headers were sent.

Move your headers to `inferenceCustomHeaders`. Check their format while doing so, because header maps written as a string or a list stopped being accepted on October 7, 2026, and v2.37337.1 reported such a value like any other invalid value.